**We've set permission rules centrally for Claude Code, but developers also write rules in their own files and pass `--allowedTools`. Is there a setting to rein that in?**

Yes: `allowManagedPermissionRulesOnly`. Set to `true` in Claude Code managed settings (the policy your organization deploys to each machine), it limits which permission rules from user, project, and local files and from `--allowedTools` apply.

Placement matters. The key goes at the top level of the JSON, beside `permissions` rather than inside it:

```json
{
  "permissions": {
    "deny": [
      "Read(./.env)"
    ]
  },
  "allowManagedPermissionRulesOnly": true
}
```

A file-based policy like this is saved as `managed-settings.json` in the operating system's system directory.